**File progress, phone invitees and streaming join in the Zoom Video SDK for Linux**

A phone user to be invited is described in the Linux Zoom Video SDK by a country code, a number and a display name, stored as `countryCode`, `phoneNumber` and `displayName` in `InvitePhoneUserInfo`. How far a file transfer has come is given by `transferredSize`, `totalSize` and a float `percentage`, the fields of `FileTransferProgress`. Anyone looking for the streaming join context should note the unusual spelling of its struct, `ZoomVideoSDKSteamingJoinContext`.

```cpp
struct InvitePhoneUserInfo {
    const zchar_t* countryCode;
    const zchar_t* phoneNumber;
    const zchar_t* displayName;
};
```